Two architects at a design firm disagree about a naming scheme for their stored project notes. Ingrid thinks `/Projects/foo/notes.md` and `/projects/foo/notes.md` are the same location, and her colleague Sam is not sure. They also want to know how long a location can be.

The `path` attribute of the `anthropic_beta_memory` data source, in the Anthropic Terraform provider (public beta), settles it. A memory is a text document inside a memory store, and `path` is its hierarchical location within that store, for example `/projects/foo/notes.md`. Paths are case-sensitive, so Ingrid's two examples are different paths. Every path starts with `/`, is unique within its store, and has a maximum of 1,024 bytes. In the data source, `path` is read-only and reports where the memory sits.